**Giving chat-only staff the company's packaged skills**

An IT lead at a logistics company runs Claude Desktop as a third-party (3P) deployment. The company distributes its own plugins, and these include skills for writing shipment reports. Cowork users had them, but the customer-service team works only in Chat and had been pasting the same instructions by hand.

Claude Desktop v1.44121.4 (2026-09-02) addressed that gap for 3P deployments. The release added support in Chat for skills that come from organization-provided plugins. It also let Chat-only users see and manage those plugins under Customize, the same way as in Cowork.

With the team's computers on that release, a customer-service agent opens Customize to find the company's plugins and can use their skills in a Chat conversation.